**Making Claude Desktop use preinstalled SSH host programs**

An administrator who has preinstalled the remote server and Claude Code on SSH hosts might try to switch Claude Desktop over to them in the Enterprise Admin Console, through a bootstrap server's response, or in a device's local configuration. None of those three places has any effect for this setting. The switch must arrive through device management, first on one pilot device, and the key that carries it is `sshHostProgramsPreinstalled`.